**After a session finishes, I want to rebuild a timeline of each workflow run in Claude Managed Agents, including the threads it opened. Which events give me that?**

Fetch the session's events from the paginated `GET /v1/sessions/{id}/events` endpoint and pick out the `workflow_run` namespace. `workflow_run.created` opens the timeline. `workflow_run.status_running` and `workflow_run.status_idle` show when the run was running or idle, while `workflow_run.phase_started` and `workflow_run.phase_ended` mark the boundaries of each phase. `workflow_run.status_ended` closes it and carries the `result`.

Threads are announced outside that namespace. When a run creates a thread, the session emits `session.thread_created` with `workflow_run_id` set to the run's id. Group threads by that field. It is `null` on any thread that a workflow run did not create.